**`client.beta.sessions.create` (Python SDK)**

`client.beta.sessions.create` creates a session for a managed agent on Claude Platform. A session is a single run of an agent inside an environment, and it is the unit of work. The call takes the agent's ID as `agent`, the environment's ID as `environment_id`, and an optional `title`.

```python
# client = anthropic.Anthropic()
# agent comes from client.beta.agents.create(...)
# environment comes from client.beta.environments.create(...)
session = client.beta.sessions.create(
    agent=agent.id,
    environment_id=environment.id,
    title="Count lines demo",
)
```